After the last bell, a middle school earth science teacher has sorted her end-of-class slips into three piles. She now has to decide what each pile of students needs next.

The Next Steps block, which ends the science teacher plan in Anthropic's `k12-lesson-differentiation` skill, routes exit-ticket results three ways:

- **Got it (exit ticket passes):** connects to the forward standard or the upcoming lesson.
- **Almost there:** gets a targeted small-group or conferring move, with the specific gap to address.
- **Needs re-teaching:** gets a specific reteach strategy, or a Tier 2/3 flag if the gap is persistent.

The three labels match the sort criteria in the plan's Formative Check, so each of her piles has a corresponding line. A Tier 2/3 flag signals that support may be needed beyond lesson-level differentiation.